Five `cma-server` names map to `cma-onprem` by a plain prefix change in self-hosted Claude Managed Agents on Kubernetes, when the deployment was first installed at 0.15.0 or earlier and the server values file has `earlierNames: true`:

| Documented name | Name to type |
| --- | --- |
| `cma-server` (Deployment and Service) | `cma-onprem` |
| `cma-server-migrate` | `cma-onprem-migrate` |
| `cma-server-environment-<name>` | `cma-onprem-environment-<name>` |
| `cma-server-db` | `cma-onprem-db` |
| `cma-server-upstream` | `cma-onprem-upstream` |

The Secret `cma-server-keys` breaks the pattern and is named `cma-onprem-server`. The `cma-server` namespace and `cma-server-image` image need no translation.